**Too many findings and one afternoon to spend**

A security analyst at a university's IT department opens her queue and sees more reported issues than she can read this week. Her question is simple: which should she look at first?

Checkmarx Triage Assist answers that question. It is the prioritization agent in the Checkmarx application security platform, and Claude powers its reasoning. Triage Assist ranks every finding by real-world risk in the customer's own environment, so the ordering reflects her systems.

The result is a prioritized list of attackable vulnerabilities. She and her colleagues start at the top and work down instead of sorting the raw findings themselves. Once an item has been prioritized, Checkmarx Remediation Assist can turn it into a fix ready for review, and Checkmarx One tracks the status of the triage and the remediation.